A leftover API key in your shell changes which credential is sent. Say you have placed an `org:admin` access token in `ANTHROPIC_AUTH_TOKEN` to register an Amazon S3 bucket for Enterprise Frontier Safeguards (EFS, beta) customer-owned storage through the Admin API, but a key is still exported too. The `ant` CLI, like the Python, TypeScript, C#, and Go SDKs, will then send the key and not the token. The fix is to remove that variable by running `unset ANTHROPIC_API_KEY`.